Before a Python app can call functions such as `list_sessions()` to browse stored Claude Agent SDK conversations, its installed SDK must be recent enough to contain them. The minimum is v0.1.51 of the `claude-agent-sdk` package, the release that added session management. In a notebook, the upgrade is one line:

```python
%pip install -U "claude-agent-sdk>=0.1.51"
```

From a shell, the same command is run as `pip install` without the leading `%`.